Elena manages a nonprofit's grant writing and has been burned before by handing off a large job and discovering at the end that it went the wrong way. She wants Claude to turn a month of channel discussion into a draft application, but she wants a say in the structure. Claude Tag, which lets a team give Claude tasks from a workspace thread, handles this on bigger tasks by showing its plan first. Elena tags Claude with the request, reads the plan, and adjusts the approach up front, for instance by asking it to lead with outcomes instead of history. She can also redirect Claude while it works. Teammates can steer too, since anyone on the team can shape how Claude works just by asking.